Picking the right tool, searching the web, pulling in a document, calling an external tool, and returning a shaped result are five jobs that a single agent can be built to perform with Claude in Microsoft Foundry hosted on Azure. Tool search handles the choice of tool, the external call goes through the MCP connector, and structured outputs give the result its shape. An agent with exactly these steps is built in the on-demand webinar featuring Amanda Wong of Anthropic and Haoran Cheng of Microsoft, titled "Claude in Microsoft Foundry: Tool Integrations in Practice."